`openTelemetry: false` is a client option in the google-cloud-sdk package of Anthropic's TypeScript SDK. Passing it to the client disables the native OpenTelemetry tracing that version 0.1.0 (2026-10-14) added. Without it, the SDK creates spans with the app's global tracer provider, if the app registers one, and requests get trace context headers from the global propagator.

```ts
{ openTelemetry: false }
```

Setting `ANTHROPIC_OPEN_TELEMETRY=false` is the alternative way to disable the same tracing.